The Video SDK Flutter 5-Minute Preflight Runbook, part of the partner-built Zoom plugin in anthropics/knowledge-work-plugins, includes a warning about naming. It states that "SDK/API names can drift by version" and asks developers to validate current names against the docs or raw docs before release. For the Flutter Video SDK, the official docs it lists include https://developers.zoom.us/docs/video-sdk/flutter/, and the raw docs paths it lists include `raw-docs/developers.zoom.us/docs/video-sdk/flutter/`.